**Q: How do I mark a comment as resolved on a Google Drive file from code?**

You resolve it by posting a reply that carries an action. In the Google Drive API v3, as documented in the google-drive-api skill of Anthropic's claude-tag-plugins repository, `POST /files/{fileId}/comments/{commentId}/replies` takes one of three bodies, which add a text reply, resolve the comment, or reopen it:

```json
{"content": "..."}
{"action": "resolve"}
{"action": "reopen"}
```

A new comment is created one level up, with `POST /files/{fileId}/comments` and a body of `{"content": "..."}`. For an anchored comment, you can optionally add `anchor` or `quotedFileContent`. Include an explicit `fields=` param on comment endpoints, since they have no default.